Daniel is a technical writer who spends weeks documenting one open-source library. He already keeps his notes in a Claude project and wants the library's code to sit beside them, so that it is part of what the project knows.

Claude's GitHub integration can add repository content to project knowledge. Daniel clicks the "+" button in the upper right corner of the project knowledge section and selects "GitHub" from the drop-down. Next he finds the library, either by searching through the repositories he can access or by pasting the repository URL. A file browser then lets him choose specific files and folders. Whatever he selects is added to the project knowledge for Claude to access and process. The menu differs slightly in a chat, where the "+" button is in the lower left corner and the option reads "Add from GitHub".